Multiplying projected full-year (annualized) net profit by 0.9235 and then by 0.153 gives the US self-employment tax figure used in Anthropic's Small Business plugin. Half of that tax is deductible and offsets income, so it is subtracted from annualized net profit to produce a number called adjusted net. These are the first two of six steps in the quarterly estimate of the tax-season-organizer skill.